Grace directs a small housing nonprofit and wants to split up the work of running its Claude account. Her office manager should handle joiners and leavers, her operations lead should control how Claude is configured, and caseworkers just need to use it.

Roles in a Claude Team or Enterprise organization match that split. The office manager fits the Admin role: Admins invite and remove people but can't change the organization settings configured in Phase 3 of Claude Academy's nonprofit tutorial on data handling and AI use policy. The operations lead needs the Owner role, because Owners change those settings. Caseworkers are Users, who use Claude and see only their own chats and what colleagues share. Above these sits a single Primary Owner, who can do everything an Owner can and also run an organization-wide data export.